No per-fetch fee appears in a budget for letting Claude read URLs through the Claude API. The amount to plan for is the standard token cost of retrieved content that ends up in the conversation context. An average 10 kB webpage, for instance, comes to about 2,500 tokens, and those tokens are what the developer pays for. This token-only billing applies to the web fetch tool, `web_fetch`.